A dream-journal app sells prepaid credits and deducts them before each reply from Claude Opus 4.5. The billing code assumes that Claude spends exactly the reasoning allowance it was given, 2,000 tokens. Month-end totals never match: some replies used less thinking, and others used more.

The allowance is `budget_tokens` in extended thinking, a deprecated setting on the Claude API. The API checks the value when the request arrives, and anything below 1,024 tokens returns a 400 error. It doesn't enforce the budget when thinking uses it up, so actual use can land on either side of the number.

The field that can't be exceeded is `max_tokens`, the hard limit. The app should base its worst-case reservation on `max_tokens` and treat the 2,000 as approximate. Without interleaved thinking, `budget_tokens` has to stay below `max_tokens`.